# Briefing: Claude Projects

**What they are.** Projects are self-contained workspaces, each with its own chat history and knowledge base. Anthropic's guide "Skills explained," dated March 5, 2026, says they are available on all paid Claude plans. It also notes that in Claude Code, projects now work differently.

**Capacity.** A project includes a 200K context window. Users upload documents, supply context and set custom instructions there, and the instructions apply to all conversations within the project. Anything placed in the knowledge base is available in every chat in that project. As project knowledge nears the context limits, Claude enables Retrieval Augmented Generation (RAG) mode, which expands capacity by up to 10x.

**Recommended uses.** Anthropic lists four:

- Persistent context, meaning background knowledge that should inform every conversation.
- Workspace organization, with a separate context for each initiative.
- Team collaboration through shared knowledge and conversation history, which is on Team and Enterprise plans.
- Custom instructions that set a project-specific tone, perspective or approach.

**Boundary with Skills.** Skills are folders of instructions, scripts and resources that Claude loads when a task calls for them. In Anthropic's distinction, a Project supplies persistent context for a specific body of work, such as a company's codebase, a research initiative or an ongoing client engagement, whereas a Skill teaches Claude how to do something. A Project might hold all the background on a product launch while a Skill teaches the team's writing standards or code review process.

**Signal to watch.** Copying the same instructions into multiple Projects indicates, according to the guide, that a Skill should be created instead.